An antiques auction site is moving its lot-title generator from JavaScript to TypeScript. After the file is renamed, the compiler rejects the line that pulls out Claude's reply:

```typescript
const title = response.content[0].text; // TypeScript error
```

The cause lies in how the Claude API TypeScript SDK types a response from `client.messages.create`. `response.content` is `ContentBlock[]`, and `ContentBlock` is a discriminated union: a set of block shapes told apart by their `.type` field. Until the code has looked at `.type`, the compiler cannot tell which shape it holds, so it refuses access to `.text`.

Testing the type narrows the union and makes the property available:

```typescript
let title = "";
for (const block of response.content) {
  if (block.type === "text") {
    title += block.text;
  }
}
```

Inside the `if`, TypeScript treats `block` as a text block, and the generator compiles without a cast.